**Q: My understanding is that installing Claude artifacts as desktop apps isn't restricted to a particular plan tier, but that certain organization setups are shut out. Is that right?**

Yes. According to Anthropic's November 24, 2026 changelog entry for the beta, installing an artifact as an app is available on all plans in Claude Desktop on Mac and Windows. Two kinds of organization are excluded: those with HIPAA-ready configurations and those with hybrid deployments can't install artifacts as apps. Availability on a plan also doesn't mean the feature starts switched on. Team plans have it on by default, though some organizations start with it off, and Enterprise plans keep it off until an Owner turns it on.